Deleting the bad value felt like enough to a developer at a laundromat chain, who had fed the wrong key into the installer for a Claude Enterprise MCP tunnel. It isn't: an API key or token stored by mistake in place of the setup token stays valid, so it needs its own handling.

- **A connect token that an install uses:** replace it. Don't simply revoke it.
- **Anything else, such as an API key:** revoking cuts off its other uses. Find those first, then have it revoked.
- **A setup token for a different tunnel:** look on that tunnel's page, which an Owner or Primary Owner opens from **Organization settings > Tunnels** in claude.ai.

On Helm, record which credential the old `tunnel-setup` Secret held before deleting it. Research preview tunnels follow this only on release 3.0.0 or later.